**Q: I'm writing types for error handling. What shape does `details` have on the undecryptable-skill error in the Claude platform's Skills API?**

On the `skill_read_blocked_undecryptable` error, the `details` field is a `SkillReadBlockedUndecryptableErrorDetails` object. That object carries an `error_code` whose value repeats the error's own code:

```
details: SkillReadBlockedUndecryptableErrorDetails
  error_code: "skill_read_blocked_undecryptable"
```

The string `"skill_read_blocked_undecryptable"` therefore appears twice: once as the error's `error_code` and once inside `details`. The error has HTTP status 409, and it signals that a custom skill named in the request is stored under an encryption key state that the workspace cannot currently decrypt.